On Monday morning, Elif is paged: since the weekend's GKE upgrade, no agent session starts and none resumes.

The cluster hosts self-hosted Claude Managed Agents sandboxes and is now on 1.37.2-gke.1325000, the version that removes the `v1alpha1` Agent Sandbox API. Yet `kubectl api-versions` still prints both `v1alpha1` and `v1beta1`, and the log of the dispatcher (`cma-dispatcher`) has `failed to convert object version` and `connection refused`.

These symptoms appear when the cluster reached that version while one of the four Agent Sandbox resource types still recorded `v1alpha1` among its stored versions, so GKE cannot update the type. Elif prints what one type records:

```sh
kubectl get crd sandboxes.agents.x-k8s.io -o jsonpath='{.status.storedVersions}'
```

Before changing that record, she finds out whether every object was re-stored as `v1beta1` on 1.36.3-gke.1767000 or a later 1.36 version. If not, she asks Google Cloud support first.